**The gateway is internal, so the session has no proxy**

Hannah runs an inference gateway inside her firm's network, and the OS proxy rules send that address direct. A developer using Claude Desktop on 3P (third-party) reports that his Code session shows no proxy variables at all.

This is the default behavior. At session start, the app asks the operating system which proxy applies to the inference endpoint, here the gateway URL. If the OS answers with a direct connection, the agent (the Claude Code engine that runs the session) gets no proxy variables and connects directly.

One exception exists: if the OS has named an `http://` or `https://` proxy for that endpoint since Claude Desktop started, the no-proxy outcome does not apply. Hannah can give the agent a fixed proxy in every session by setting `egressProxyUrl` in managed configuration, on Claude Desktop 1.44121.1 or later, and then quitting and reopening the app.